**Scope of the bootstrap consent prompt**

The consent prompt in Claude Desktop, titled **Apply settings from your organization?**, covers only values that a bootstrap response delivers. A bootstrap response is the JSON configuration returned by an organization-hosted bootstrap server. The same keys delivered through device management apply without prompting, so the requirement depends on how the value is delivered as well as on the key.